**Commands run unsandboxed although Bash sandboxing is on**

Turning on Bash sandboxing in Claude Code doesn't guarantee that it started. If startup failed, Claude's shell commands can run outside the sandbox that normally restricts their writes and network hosts. Two signs reveal this state: `/sandbox` opens with only its **Dependencies** tab, or `/status` includes `Sandbox not running`. Correct the cause that `/sandbox` or `/status` reports, then start Claude Code again.